**Q: Our group has a parent organization with several child organizations under it on Claude Enterprise. I want one report that covers all of them. Who creates the key, and where?**

For the Usage and Cost Analytics API (beta), Claude Enterprise organizations send a key with the `read:analytics` scope. The person who makes it is the primary owner, and there are two steps, both in claude.ai: turn on the Analytics API first, then create the key.

The level at which the key is created matters in your setup. Reporting across a parent organization's child organizations takes a `read:analytics` key that was created at the parent organization level, so ask for it there instead of from one of the children.